An unchanged conversation history can stop producing cache hits right after one unusually long turn, with no error returned. The turn added more than 20 positions of content, so the newest breakpoint could not reach back to the entry the previous request left. Keeping a marker within 20 positions of that last cached block avoids the miss, as does dropping an extra `cache_control` breakpoint roughly every 15 positions through the turn. Claude prompt caching calls this limit the 20-block lookback window.